A Claude subscriber who wants to run the Claude Agent SDK on a plan has a dedicated allowance for it from June 15, 2026. Eligible Pro, Max, Team, and Enterprise users can claim it, it renews with each billing cycle, and it can be spent on Agent SDK usage only. This allowance is called the Agent SDK monthly credit. Someone working through a Claude Platform account with an API key gets no such credit.